**Self-hosted Claude Managed Agents is a separate offering**

Self-hosted Claude Managed Agents runs the entire Managed Agents service on your own infrastructure. That is broader than self-hosted sandboxes (beta), where only the sandbox sits on your machines and Anthropic continues to run the agent. The distinction matters for zero data retention (ZDR): Managed Agents is not eligible, with one exception for self-hosted Managed Agents under Legacy ZDR. Sessions are stateful resources, so their transcripts persist until you delete them.